### Can ineligible customers share the EFS workspace?

*Not every customer of ours will qualify for EFS. It'd be easiest to send them through the same workspace as everyone else. And does storage need anything special?*

They need a workspace of their own. Before you serve a customer who isn't eligible for Enterprise Frontier Safeguards (EFS) on Claude Platform, create a separate workspace with EFS off and Human Review on. Human Review is an Anthropic team's review of what safety monitoring finds, and turning on EFS switches it off for a workspace.

Storage matters for some models. In the non-EFS workspace, models that require 30-day data retention need the **Anthropic managed** card, which is the Claude Console's option for storage that Anthropic runs.

The extra workspace is optional when every customer you serve is eligible for EFS.